Enterprises that run agents can scale them securely with less difficulty when they have more control and visibility over them, and Anthropic says an open standard it began supporting on December 8, 2026 provides this. Under the standard, an agent reaches tools and systems with an identity that can be traced and with access that is scoped. It is built on OAuth and is called Workload Authorization Grant, abbreviated WAG.